Priya maintains a small weather helper for a farming cooperative. Sometimes the outside weather service does not respond, and she wants the model to learn that the lookup failed instead of working with an empty answer.

On a Model Context Protocol (MCP) server written with the Python SDK (2.4.0 or higher), the tool should raise a `ToolError` at the point of failure:

```python
forecast_data = await make_nws_request(forecast_url)

if not forecast_data:
    raise ToolError("Unable to fetch detailed forecast.")
```

In this example `make_nws_request` is a helper that calls the National Weather Service API and returns `None` when the request fails. The client receives the `ToolError` as a tool result marked as an error, which lets the model see what went wrong. An empty but valid answer is a different case: the MCP weather tutorial treats "no active alerts" as an empty list and raises no error for it.